**The row format used by payroll-prep**

The payroll-prep skill in Anthropic's small-business plugin normalizes timesheet data into one row per person per day. Each row holds the date, in, out, break, regular hours, overtime hours and PTO (paid time off). It also records the job or class, but only if the business tracks labor to jobs.